Each time a shared library changes, an infrastructure engineer writes upgrade instructions, sends them to every team and waits for each to do the same job by hand. He is looking for a different model.

Spotify built one and calls it fleet management, according to Niklas Gustavsson, its Chief Architect and VP of Engineering, in his Office Hours interview with Boris Cherny. Before it existed, Spotify handled a migration by sending a description or tutorial to all its teams and asking them to migrate all their components manually. Fleet management is infrastructure designed to replace that process by applying mutations, meaning code changes, across the entire code base, which lives in thousands of repositories. Cherny summed up the reason for it: "Because every team was kind of doing the same thing."